Before approving a paid test run on the Claude API, a project owner will want an expected cost, and that figure rests on token estimates plus live pricing. Guessing the size of the prompts isn't necessary, and neither is running them through a model to find out. The Claude API can report the token count of prompts and files with no inference involved. The feature that returns this count is `count_tokens`.